User profile IDs on Amazon Bedrock and Vertex AI aren't confirmed by a successful response. The ID, which begins with `uprof_`, identifies the end customer to whom a Claude request is attributed. A request carrying it can succeed on either platform without that success showing that the ID matches an existing profile. Store the ID that `POST /v1/user_profiles` returned on your customer record and send that value, rather than treating a normal reply as evidence that the ID is right.